**Q: Who decides whether a worker's answer is finished in math-proof's siege skill?**

The plugin's bookkeeping script does, through its `answers` command. The orchestrating session in `/math-proof:siege` is never the one to make that call, and it does not read the workers' answer files beyond confirming that they exist with `test -s`. Once all workers in a wave have returned, the session runs the command with the run directory and the stems of the wave's query files:

```
SCRIPT answers DIR {Q1} {Q2} …
```

Here SCRIPT stands for the bookkeeping script and DIR for the run directory's absolute path. The script reports each query as answered, partial or no answer.